**Worked Example: A Week of Sales Work with the Common Room Plugin for Claude**

Consider a hypothetical sales representative who uses the Common Room plugin from the Claude marketplace. She has three tasks: find people to approach, write to them, and get ready for the calls ahead of her. A different feature of the plugin handles each one.

**Task 1: Build a list.** She turns to Prospecting, which can build prospect lists by industry, size, location, or signal activity. The feature supports two aims, so she has a choice to make. She can look for net-new companies, or she can surface warm contacts inside existing accounts. This week she picks the second aim and uses signal activity as her criterion.

**Task 2: Draft the messages.** For a contact on that list, she uses Compose Outreach. Its drafts are based on the contact's real activity and signals, and they can take the form of an email, a call script, or a LinkedIn message. She asks for an email for one contact and a call script for another whom she plans to phone.

**Task 3: Look ahead.** Finally she generates a Weekly Prep Brief. This briefing takes in every external call in the next seven days, and it includes company context, attendee profiles, signal highlights, and recommended objectives.

Signals run through all three tasks in different roles. They act as a list criterion in Prospecting, as grounding for drafts in Compose Outreach, and as highlights in the Weekly Prep Brief.